# How to build a deck file with the pptx-author skill

These steps follow the pptx-author skill in the market-researcher plugin of Anthropic's financial-services repository, which tells Claude how to produce a PowerPoint file in a headless managed-agent session.

1. **Prepare the output folder.** The skill's output contract puts the deck at `./out/<name>.pptx`. If `./out/` is missing, Claude creates it.
2. **Check for a firm template.** When one is mounted at `./templates/`, Claude uses it. Otherwise the default layouts are used.
3. **Write a short Python script** with the `python-pptx` library. The skill shows this pattern:

```python
from pptx import Presentation
from pptx.util import Inches, Pt

prs = Presentation("./templates/firm-template.pptx")  # if a template is provided
# or: prs = Presentation()

slide = prs.slides.add_slide(prs.slide_layouts[5])    # title-only
slide.shapes.title.text = "Valuation Summary"
# ... add tables / charts / text boxes ...

prs.save("./out/pitch-<target>.pptx")
```

   The template decision from step 2 appears in the `Presentation` call: the path `./templates/firm-template.pptx` is passed when a template is provided, and the call is left empty when none is. Layout index 5 gives a title-only slide, `slide.shapes.title.text` sets its heading, and tables, charts or text boxes are added after that.

4. **Run the script with Bash.** The `prs.save(...)` line writes the deck under `./out/`.
5. **Report the location.** Claude returns the relative path in its final message, which lets the orchestration layer collect the finished file.